**Q: We've got a pile of destination names in our Common Room data and honestly I can't tell which are outreach sequences and which just write to the CRM. Is there a pattern?**

There is, and the manager-report skill in the Common Room plugin spells it out. Destinations named `addTo…Sequence` are sequences. Destinations named `exportTo…` or `create…Prospect` create CRM records. The distinction matters because a workflow often sends one contact to several destinations, such as an Outreach sequence plus a Salesforce export.

The skill has Claude fetch the destination names in use once, by querying the `actions` metric grouped by `["sepDestination"]` with `repMetrics: ["recordsAddedToSep"]`.